After a week away, the maintainer of a Claude-powered chess-commentary bot scores a new prompt and finds it three points above the number saved on day one. Keeping it looks obvious.

That saved figure may be stale. In eval hill-climbing, where each round changes a Claude app and re-scores it on a fixed eval, identical code commonly drifts by a few points between measurement days. A three-point gain could be nothing more than that drift. So whenever time or an environment change separates the baseline from a round, a no-change control is scored alongside the candidate. The control is the app without the change, run under today's conditions. The decision to keep or revert is then gated against the control's score rather than the old baseline number. If today's control also lands about three points higher, the new prompt hasn't shown a gain.